**Telling Claude Code what to do from a GitHub Actions step**

A workflow step that runs Claude Code needs exactly one prompt, and it can arrive in two forms: written inline in the workflow YAML, or kept in a separate file whose path is handed to the step. In the Claude Code Base Action (`anthropics/claude-code-base-action@beta`), the inline form goes in the `prompt` input and the file form goes in `prompt_file`. Leaving both out is not permitted, and neither is setting them together.

```yaml
- name: Run Claude Code with prompt file
  uses: anthropics/claude-code-base-action@beta
  with:
    prompt_file: "/path/to/prompt.txt"
    claude_args: '--allowedTools "Bash(git:*),Read,Glob,Grep"'
    anthropic_api_key: ${{ secrets.ANTHROPIC_API_KEY }}
```